Active users, total tool calls and directory rank are the three figures a connector owner can follow over time to track adoption of a connector published in Claude's directory. They appear on the Claude connector observability dashboard. Anthropic made that dashboard available as a public beta on June 8, 2026, for owners of connectors, which are built on the Model Context Protocol (MCP).